**Go SDK: which field shows that a tool call was denied?**

I'm building a report in Go of tool calls that Claude Managed Agents refused or paused. A Python teammate said to read `evaluated_permission`, but what is it called on my side? We also run multiagent sessions.

**Answer:** In the Go SDK the field is `EvaluatedPermission`, and C# spells it the same way. Java and PHP use `evaluatedPermission`, and `evaluated_permission` is the spelling elsewhere. In Claude Managed Agents (beta), that field is where you see tool calls the server denied or paused. Read it on all three tool event types:

- `agent.tool_use`
- `agent.mcp_tool_use`
- `agent.custom_tool_use`

For your multiagent sessions, add one more step to the report: list each thread's events as well as the session's events.